**Q: HTTP or SSE? The Add connector form in Claude for Government wants a Transport and I don't know which one to pick.**

Pick whichever your server supports. A connector links Claude to a service that runs a Model Context Protocol (MCP) server, and the **Transport** setting selects how Claude talks to that server. The two options are HTTP and SSE, and the right one is determined by the server. If you didn't build it yourself, ask the team or vendor that runs it which transport it supports. Transport is a separate field from **Authentication**, which selects how Claude proves who it is to the server.